The Claude for Open Source Program, in which Anthropic gives open-source contributors 6 months of free Claude Max 20x, has a category for active contributors. It invites applications from people who have authored 100 or more pull requests merged into repos they don't own. The count covers the last 12 months, and only merged pull requests in other people's repos go toward it.